Seven fields make up `usage` on the session object in Claude Managed Agents (beta): `input_tokens`, `output_tokens`, `cache_read_input_tokens`, `cache_creation`, `list_cost`, `active_seconds`, and `server_tool_use`. The values are cumulative for the session. For the latest totals, fetch the session after it goes idle.

```json
{
  "id": "sesn_01...",
  "status": "idle",
  "usage": {
    "input_tokens": 5000,
    "output_tokens": 3200,
    "cache_read_input_tokens": 20000,
    "cache_creation": {
      "ephemeral_5m_input_tokens": 2000,
      "ephemeral_1h_input_tokens": 0
    },
    "list_cost": {
      "amount": "187",
      "currency": "USD"
    },
    "active_seconds": 342.5,
    "server_tool_use": {
      "web_search_requests": 3,
      "web_fetch_requests": 0
    }
  }
}
```